Keisha, a caterer, has a list of promising local companies but no person to address at any of them, and she does not subscribe to a data provider. The lead-finder skill in Anthropic's Small Business plugin names four places to discover contacts in that situation. The first is the team and about pages on a company's own website. The second is public filings that name officers. The third is association member listings, which the skill says often include a named contact. The fourth is responses to reviews, which it says are frequently signed by the owner. These belong to the skill's web research path, used when Apollo is not connected. For one of Keisha's prospects, a signed reply to a customer review may be where the owner's name turns up.